**Bringing back last year's project**

Kenji plans his company's annual sales conference. Last autumn he archived the Cowork project for it, and now he is about to retype its instructions from old notes.

He doesn't have to. His company deploys Claude Desktop with its own model provider, and in that setup archiving keeps a project's name, instructions, links and memory. He opens the **Archived** tab on the Projects page and chooses **Unarchive** to bring the project back. If his company has turned on the project coordinator, he can read an archived project's chats and tasks, but he can't continue them until he unarchives it. That limit also covers projects he archived in an earlier version of the app.